**Troubleshooting: an expected local session is missing from the Compliance API**

*Applies to:* Claude Enterprise organizations calling the local session endpoints under `/v1/compliance/apps/sessions/local`, which return conversations that ran on users' machines. Coverage of some products is in beta.

**Symptom: fetching by ID returns 400.**
`GET /v1/compliance/apps/sessions/local/{session_id}` answers 400 Bad Request when the ID is malformed.

**Symptom: fetching by ID returns 404.**
For a session lookup, four situations produce the same 404 Not Found, and the response does not say which applies:

* The session belongs to an organization your key cannot read, including one under another parent organization.
* No such session exists.
* The session is under zero data retention.
* All of its calls have aged past retention.

**Symptom: an old session never appeared in the list.**
At least one captured Claude API call is required for listing. A session that finished before capture began for your organization has none. One that was in progress when capture began is listed, with `created_at` set to its first captured call.

**Symptom: an incremental poll skipped a session.**
Check how `updated_at.gte` is set. Calls take a short time to become queryable, and the list's `updated_at` can lag momentarily. A bound equal to the previous run's exact time drops, silently and for good, any session whose last call was still being indexed then. Move the bound a few minutes before the previous run's start.

**Symptom: older activity vanished all at once.**
The organization's custom conversation retention period may have changed. The endpoints immediately hide activity older than the current period. Messages are stored for the period in effect at their capture, so extending the setting cannot recover content that has expired.

**Symptom: the session is listed but some messages are unavailable.**
This can happen, for example when Anthropic's data-handling policies withhold the content.